**The visual token limit acting alone in Claude's resize step**

The visual token limit caps an image's cost, `⌈width / 28⌉ × ⌈height / 28⌉`, and it applies even if both sides are within the edge limit on side length. An A4 page scanned at 130 DPI shows this on a standard-tier Claude model. It measures 1075×1520 px, under 1,568 px each way, yet costs 39 × 55 = 2,145 tokens against a budget of 1,568. Claude resizes it to 924×1307. Overlooking this case is the most common cause of misaligned coordinates.